**Worked example: adding MCP servers to Claude Code from another client's instructions**

Dana wants two Model Context Protocol (MCP) servers in Claude Code. One setup page was written for Cursor, the other for Claude Desktop, and neither shows a `claude mcp add` command. That is no obstacle, since MCP servers work across clients. She scans each page for one of three inputs: a URL (a remote server), a launch command such as `npx -y <MCP_SERVER_PACKAGE>` (a server that runs on her machine), or an `mcpServers` JSON block (configuration for another client's settings file).

**First server.** The page gives `https://api.company.com/sse`, says the endpoint uses Server-Sent Events (SSE) only, and asks for an API key header. SSE is a deprecated transport, but no HTTP alternative is offered. Dana's Claude Code is older than v2.1.265, so it can't switch from HTTP to SSE automatically, and she names the transport herself:

```bash
claude mcp add --transport sse private-api https://api.company.com/sse \
  --header "X-API-Key: your-key-here"
```

The same flag is how any version connects over SSE directly.

**Second server.** This page lists `wss://mcp.example.com/socket`, a WebSocket address. WebSocket servers are configured in `.mcp.json` or with `claude mcp add-json`, using `"type":"ws"`:

```bash
claude mcp add-json socket-server \
  '{"type":"ws","url":"wss://mcp.example.com/socket","headers":{"Authorization":"Bearer YOUR_TOKEN"}}'
```

WebSocket authentication happens through headers alone. Dana has a static token, so it goes in `headers`. Had she needed a token generated at connect time, she would have used `headersHelper`.

**Where the entries went.** Both commands wrote to local scope, the default. Adding `--scope project` or `--scope user` would have selected one of those scopes.